When a plugin belongs to an individual member, the archive of each version holds files that are the member's own. The Claude compliance activity feed (`GET /v1/compliance/activities`) logs a download of that kind of archive. From the entry you can tell who owns the plugin (`owner_user_id`), which personal marketplace it lives in (`marketplace_id`), which plugin it is (`plugin_id`), and exactly which version was taken (`plugin_version_id`). These entries have the type `claude_plugin_archive_accessed`.